Context-dependent evals are one category of test case in Anthropic's "A guide to the anatomy of effective commerce agents" (September 2, 2026). They cover requests whose right answer depends on surrounding state: references to what is on screen, constraints carried over from earlier turns, and writes against an existing cart. Memory is evaluated in this category too, and the guide says to check that memories were extracted, that they were retrieved, and that they changed the answer.